A product manager for a meal-delivery service is planning next quarter. She needs to weigh possible improvements against their cost, and she wants to see which groups of customers the research uncovered.

Two tables in the output template of `/research-synthesis` cover this. The skill is in the Design plugin of Anthropic's anthropics/knowledge-work-plugins repository. Its "Insights → Opportunities" table pairs what was learned with what could be done, then rates Impact and Effort as High/Med/Low:

```markdown
| Insight | Opportunity | Impact | Effort |
|---|---|---|---|
| [What we learned] | [What we could do] | High/Med/Low | High/Med/Low |
```

The second table, under User Segments Identified, describes each group of users. Its columns are Segment, Characteristics, Needs and Size, and Size is given as a rough percentage:

```markdown
| Segment | Characteristics | Needs | Size |
|---|---|---|---|
| [Name] | [Description] | [Key needs] | [Rough %] |
```